Two analysts at an accounting firm each kept a list of a client's wallets, and their manager, Yuki, merged the lists into one file for Tres Finance. The same wallet now appears twice. She asks which copy will be kept.

The tres-wallets-upload skill in the TRES Finance plugin for Claude Code leaves that choice to her. When a batch (the set of wallets being uploaded together) contains a duplicate, the skill tells Claude to mark both rows as errors, and the user must remove or fix one of them.

Yuki can delete one row if it is a plain repeat, or correct it if one analyst entered the wrong details. This rule concerns duplicates inside the batch. A wallet that already exists in Tres Finance is a separate case, which the skill marks as a yellow warning and proceeds with.